Suppose a schema declares `city`, `country`, and `postcode`, and a developer wants to know whether the second value will always be the country. With Claude structured outputs, that holds among required properties of a JSON output, since those follow the schema's `properties` order. An optional property may land anywhere with most schemas, and a strict tool's input may be arranged in any sequence. The practice that works in all of these cases is reading each value by key. Certain rules differ for Claude 5.5 and earlier models.